**Q: Can someone show a full TypeScript Agent SDK call where my own commit format applies and Claude Code's doesn't interfere?**

Put your rule in `append` on the `claude_code` preset, then switch off the competing built-in context:

```typescript
import { query } from "@anthropic-ai/claude-agent-sdk";

for await (const message of query({
  prompt: "Commit the staged changes for ticket PROJ-142",
  options: {
    systemPrompt: {
      type: "preset",
      preset: "claude_code",
      append: "Write commit messages as: <ticket id>: <summary>. Add no trailers."
    },
    settings: {
      includeGitInstructions: false,
      attribution: { commit: "", pr: "" }
    },
    allowedTools: ["Bash(git commit *)"]
  }
})) {
  if (message.type === "result") console.log(message.subtype);
}
```

The empty `attribution` strings remove the `Co-Authored-By` trailer and the pull request footer. Setting `includeGitInstructions` to `false` keeps Claude Code's commit workflow instructions from competing with yours. To verify, run it in a repository with staged changes, then check `git log -1`: the message ends without a `Co-Authored-By` trailer.